# Major Revision and Minor Refinement Compared

The iteration protocol of the Skill 9 Meta-Framework, part of the scientific-problem-selection skill in Anthropic's Bio-Research plugin, has two tracks. They differ in how far back the researcher goes and how much work is redone.

| | Major revision | Minor refinement |
|---|---|---|
| First step | Pause and acknowledge that the process is working, since it caught a problem | Update the specific document, for example the parameter strategy |
| Next | Return to the indicated skill, usually Skill 1 or 2, bringing forward what was learned | Check whether the change has downstream effects |
| Finish | Run the revised idea through the workflow again | Update the integration document so everything stays coherent |

A major revision does not mean starting from scratch. According to the Meta-Framework, the second pass is faster, and multiple iterations are acceptable because they are better than years on the wrong project.

Red flags from the early skills show what sends a researcher back to Skill 1, the ideation stage. In Skill 2, each assumption behind the idea receives a risk score from 1 to 5. Risk-5 assumptions that lie more than 2 years out call for reframing the problem, while having more than 3 assumptions at risk 4-5 calls for simplifying or changing the approach. In Skill 3, the researcher chooses an optimization function and rates the project's impact on two axes. A LOW score on both axes means looking for a higher-impact angle, and a mismatch in the optimization function means reframing the problem.

A minor refinement involves no new run through the workflow. The researcher edits one document, traces what else the edit changes, and brings the integration document up to date.